**I put `eager_input_streaming` under `properties` with my other parameters. Is that the right spot?**

Move it up. In a Claude API tool definition, `eager_input_streaming` is a top-level field, a sibling of `name`, `description`, and `input_schema`. The `properties` object inside the schema is for the tool's inputs.

```json
{
  "name": "write_file",
  "description": "Write text to a file",
  "eager_input_streaming": true,
  "input_schema": {
    "type": "object",
    "properties": {
      "path": {"type": "string"},
      "contents": {"type": "string", "description": "Full file contents"}
    },
    "required": ["path", "contents"]
  }
}
```

Placed there, it turns off input buffering for `write_file` on streamed requests, so a long `contents` value arrives in fragments as it is generated. The API then doesn't validate the parameter, so your client needs to handle invalid JSON.